Your success criteria are written down and your Claude-powered support bot is answering test messages, but its prompts may still need testing and optimization before production use. To judge whether the solution is ready, assess the chatbot's performance systematically, drawing on qualitative methods as well as quantitative ones. What makes prompt optimization possible is a strong empirical evaluation based on those same success criteria.